While migrating a test suite in VS Code, Noah asked Claude Code to divide the work among several helpers. One of them seemed to be heading in the wrong direction, and he wanted to see what it was doing and halt only that one.

The Claude Code extension for VS Code gained an agent map in version 2.1.269 (September 11, 2026). A pill in the footer, labeled "N agents" with N as the count, opens a map of the session's sub-agents, the helper agents doing parts of the task. Each sub-agent has its own card. Noah can open a transcript, which is read-only, and use Stop agent on the one that went astray.

The same release added live progress rows for running subagents under the tool-call groups in Focus view, so he can also follow their progress there.